**The end-date message for Auto mode's built-in safety check**

The end-date message is a notice in Claude Desktop on third-party (3P) with an LLM gateway that states when Auto mode's built-in safety check will end. In Auto mode, a safety check reviews Claude's actions and blocks the ones it judges risky. A user who sees this notice can keep working. The action falls to the administrator, who needs to prepare the organization's gateway and devices before the check ends.